Priya is building a terminal chatbot for her warehouse team in TypeScript. It asks Claude a question, Claude requests a stock lookup, the lookup runs, and then the program prints nothing useful, because she made only one request.

She needs the loop from the TypeScript version of the Model Context Protocol (MCP) tutorial "Build an MCP client" (docs version 2026-07-28). Its `processQuery` method sends the conversation to Claude through the Messages API and keeps going while Claude asks for tools. After each round of tool calls, it adds two messages to the history, first Claude's assistant message and then one user message that holds the tool results:

```typescript
this.messages.push({ role: "assistant", content: response.content });
this.messages.push({ role: "user", content: toolResults });
```

The next pass through the loop sends the extended `this.messages` array back to Claude with `this.anthropic.messages.create`.